**Add simulator…** is the item at the end of the device list in the iOS Simulator pane of Claude Code Desktop (public beta on macOS). Select it and choose an iPhone Duo device type when the list has no iPhone Duo yet. To open an iPhone Duo in the pane, either switch the pane to it yourself or name the device when you ask Claude to run the app:

```text
Run the app on the iPhone Duo simulator and check the settings screen closed, half open, and open.
```

The iPhone Duo needs Claude Desktop v4.29.0 or later and Xcode 27.1 or later.